**Q: I set up a fresh project, installed the MCP Python SDK, and `from mcp.server.fastmcp import FastMCP` blows up. That's the standard import, isn't it? What did I break?**

The likely cause is your SDK version. That import belongs to version 1 of the MCP Python SDK. In version 2, the `FastMCP` class was renamed `MCPServer`, so the line you pasted fails when version 2 is installed.

To keep using `FastMCP` in your own project, pin the SDK below version 2 by installing this package specifier:

```
"mcp[cli]<2"
```

With version 1 in place, this code works:

```python
from mcp.server.fastmcp import FastMCP

mcp = FastMCP("DocumentMCP", log_level="ERROR")
```

The starter project for Claude Academy's "Introduction to Model Context Protocol" course avoids this problem, because its setup installs version 1 for you.